# Look up your starting model: four Claude Sonnet 5.6 differences

Not every difference in Claude Sonnet 5.6 applies to every migration. Find your current model in the middle column to see what changes for your Messages API code.

| Topic | Moving from | On Claude Sonnet 5.6 |
| --- | --- | --- |
| Tokenizer | Sonnet 5.5, Sonnet 5, Haiku 5.5 | Unchanged |
| Tokenizer | Sonnet 4.6, Sonnet 4.5, Sonnet 4, Haiku 4.5 | About 30 percent more tokens for the same text, depending on content |
| Minimum cacheable prompt | Sonnet 5, Sonnet 4.6, Sonnet 4.5, Sonnet 4 | 512 tokens instead of 1,024 |
| Minimum cacheable prompt | Haiku 4.5 | 512 tokens instead of 4,096 |
| Default effort | Sonnet 5.5, Sonnet 5, Sonnet 4.6 | `medium` instead of `high` |
| Rate limits on the Claude API | Sonnet 5.5 | Shared with Sonnet 5.5, custom limits included |

## Acting on the table

- **Tokens:** With the larger counts, revisit `max_tokens` and your cost estimates. An unchanged tokenizer doesn't guarantee unchanged totals, since the API can add a different number of tokens for your system prompt and tools. Measure a few whole requests in every case.
- **Prompt caching:** Prompts that fell below the old minimum may now qualify.
- **Effort:** The lower default affects requests that set no level, and it raises no error. Specify `high` to remain there, or try several levels.
- **Capacity:** Although the rate limits are shared, Claude Sonnet 5.6 has a ramp limit of its own, so transfer heavy traffic in stages. The model doesn't support Priority Tier, and anyone with a commitment needs a capacity plan that doesn't count on it.